Port 6080 is the first item on the troubleshooting list for a browser that does not show up: the advice is to confirm the port is accessible. The other two items are refreshing the page for NoVNC, which provides visual access to the containerized browser, and making sure enough resources are allocated to Docker. These tips come from the README of browser-use-demo, the Browser Automation Demo in Anthropic's claude-quickstarts repository.